Hours into a proof search, a hobbyist mathematician hits a usage limit. Several helpers were writing at that moment, and he wonders how a half-written argument is kept from being taken for a complete one.

The math-proof plugin's `/math-proof:siege` skill relies on a marker. Workers, the sub-agents that each answer one question, write to their answer files as they go, and a worker that finishes makes this the last line, with {Q} the stem of its query file:

```
=== END OF ANSWER {Q} ===
```

That end line is how a finished answer is told from one whose worker was cut off part-way by a usage limit, an error or its turn limit. The bookkeeping script checks for the line, and the orchestrating Claude session never does. A file that a worker began but never finished is reported as "partial".